**Q: Slightly nervous question: several production sessions share one Claude Managed Agents agent. If I start a test session with overrides, could I change what those sessions get, or bump the "latest" version?**

Neither happens. In Claude Managed Agents (beta), passing `agent` as an `agent_with_overrides` object affects only the session that the request creates. The agent resource is not modified, and no new agent version is created. Other sessions referencing the same agent are unaffected, so your test can swap `model`, clear `system`, or list different `tools` on its own.

The same scope means overrides don't carry to your next session. A later create call that passes just the agent ID string uses the agent's latest version as stored.